A platform engineer at a logistics company looks after two Claude organizations. One is a Claude Console organization, and the other is a Claude Enterprise organization. His manager asks for a monthly picture of tokens consumed and money spent in each, and he would rather not write two separate integrations.

Anthropic's Usage and Cost Analytics API, in beta since October 29, 2026, suits this case. It reports token usage and cost for Claude Console organizations and Claude Enterprise organizations through the same endpoints, so the engineer can call one set of endpoints for either kind of organization. His requests must carry the `analytics-usage-cost-2026-08-24` header while he uses the beta, and he can group the results by model or workspace for the manager's report.